**Timeline: from the Part 4 check to a revised postmortem**

Part 4 of Anthropic's "Ship Your First Managed Agent" workshop adds file output in the form of a postmortem PDF. This sequence follows the workshop's AGENTS.md, the notes for the coding agent that writes the code.

**After implementing.** The coding agent runs `python check.py --part N` for the part, without waiting to be asked. The check drives the live API and prints PASS or FAIL per part, and failures are fixed and rerun until it passes.

**After the pass.** Three short bullets follow: what changed, the Claude Managed Agents concept used, and where to see it in the dashboard.

**A few seconds after an agent turn ends.** Files that the agent wrote under `/mnt/session/outputs/` appear in `files.list(scope_id=session_id)`.

**When the learner wants a different report.** The coding agent edits `skills/postmortem-report/SKILL.md`, which controls what the postmortem must contain and how it should look. Earlier parts have their own optional files: `prompts/commander.md` for what the commander is told (Part 1), `prompts/investigator.md` for an investigator's briefing and what it hands back (Part 2), and `memory-seed/*.md` for what the team already knows (Part 3).

**On the next dashboard rerun or `check.py` run.** The changed skill folder becomes a new skill version. A changed prompt would likewise become a new agent version, and a changed `memory-seed/` a freshly seeded memory store.

**In a new session.** The revised skill is seen here. Any session that was already running keeps what it started with.